**Background agent sessions and Claude Code updates**

Background agent sessions in Claude Code changed how they handle updates in version 2.1.163, released on June 4, 2026. From that release, they moved to a new Claude Code version in the background. As a result, opening one of these sessions after an update no longer waited on a cold restart.